**`docker compose logs tunnel-client` for MCP tunnel verification**

`docker compose logs tunnel-client` prints the log of the tunnel client in a Claude Enterprise MCP tunnel stack running on Docker Compose. Piped through `grep`, it verifies the tunnel's connection by keeping only the `relay authenticated` lines, which show that Anthropic accepted the connect token, and any `at capacity` lines. Run it in the deployment directory:

```bash
docker compose logs tunnel-client | grep -E "relay authenticated|at capacity"
```